The browser-usage rule for the Claude API applies to internal tools exactly as it applies to public sites: send requests from your own back end, never from code executing in a browser. The Anthropic TypeScript SDK (`@anthropic-ai/sdk`) reflects this rule by leaving web browser support disabled by default, so that API credentials are not exposed. Restricting a page to colleagues does not hide a key placed in its code, because each person who can open that page is able to copy the credential and use it for anything it allows.